The cold start problem, in Anthropic's legal adoption roadmap, is addressed by using Claude itself to analyze the department's legal ticket requests. The roadmap recommends pointing Claude at the legal team's inbox, its ticket queues and other work in order to figure out what Claude might be able to assist the department with. This step sits in the foundation phase and follows the setup of access and connectors.